Suppose an application rewrites an old user message in its conversation history, then resends that history to Claude Sonnet 5.6 along with the `thinking` blocks from later responses. The Messages API can reject that request with a 400 error, because content ahead of the returned blocks was altered. The requirement involved concerns earlier turns: whenever thinking blocks go back to Claude Sonnet 5.6, whatever precedes them has to be kept as it was.